A consultant supports three clients, one calling Anthropic directly, one on AWS and one on Google Cloud. She hoped to reuse a single teardown script for removing old agent memories, and the sign-in part is the piece that won't carry over.

The example requests for the beta Delete a Memory Store endpoint authenticate differently on each platform. The Claude API uses an API key:

```bash
-H "Authorization: Bearer $ANTHROPIC_API_KEY"
```

Claude Platform on AWS uses AWS SigV4 signing plus two headers:

```bash
--aws-sigv4 "aws:amz:$AWS_REGION:aws-external-anthropic" \
--user "$AWS_ACCESS_KEY_ID:$AWS_SECRET_ACCESS_KEY" \
-H "x-amz-security-token: $AWS_SESSION_TOKEN" \
-H "anthropic-workspace-id: $ANTHROPIC_AWS_WORKSPACE_ID"
```

Google Cloud (Anthropic managed) uses a gcloud token, with the project and workspace ID placed in the URL path:

```bash
-H "Authorization: Bearer $(gcloud auth application-default print-access-token)"
```

All three examples send `anthropic-version: 2026-10-21` and `anthropic-beta: agent-memory-2026-07-22`, so her script can share those lines. On each platform, deleting a memory store irreversibly removes its memories and memory versions.